The tres-settings-management skill in the TRES Finance plugin for Claude Code lays out how Claude should handle the request "Change the cost basis method to LIFO". Claude first queries the current strategy, then shows the current and new values, as in "Current: FIFO → New: LIFO". It warns: "Changing the cost basis method will trigger recalculation. This affects all historical gain/loss calculations." After asking for approval, it executes the mutation.

```graphql
admin { organizationSettings { costBasisStrategy } }
```

```graphql
setOrganizationSettings(costBasisStrategy: LIFO)
```